If the primary endpoint is measured on a continuous scale, the protocol's analysis adjusts the treatment comparison for the baseline value, age, sex and stratification factors. It then reports least squares means, the difference between treatments with its 95% CI, a two-sided p-value and an effect size. The clinical-trial-protocol skill in Anthropic's anthropics/life-sciences repository specifies ANCOVA for this case and writes the model as follows:

`Y = Treatment + Baseline_Value + Age + Sex + [Stratification_Factors] + Error`